# Before and after: one trial server becomes two in self-hosted Claude Managed Agents

Access to self-hosted Claude Managed Agents is requested through your Anthropic account team. This comparison follows a deployment from a single trial server to a pair of servers on one database.

**Before.** On default settings, the trial server listens on `127.0.0.1:8400`, writes `text` logs from `info` level up, and keeps its data in `memory`. A restart wipes that data. None of the database settings other than `store.backend` applies yet.

**After.** Both servers use this settings file:

```yaml
server:
  addr: 0.0.0.0:8400
store:
  backend: postgres
  event_poll_interval: 25ms
```

Choosing `postgres` makes `store.database_url` (`CMA_STORE__DATABASE_URL`) mandatory, since it has no default. Three more connection strings inherit its value unless you set them:

| Setting | Used for | Pooler in transaction mode |
| --- | --- | --- |
| `store.listen_database_url` | The one connection that listens for notifications | Can't carry it |
| `store.migrate_database_url` | The `migrate` command | Can't carry it |
| `store.control_database_url` | Upkeep connections, such as the heartbeat | No such restriction listed |

If the main string points at a pooler in transaction mode, the first two need strings of their own. The third is there when you want the server's upkeep connections on a separate string.

A second server also introduces a short delay. Suppose a client streams a session from server B while server A records an event. Server B asks the database for the latest events of its streamed sessions once per `store.event_poll_interval`, so the event arrives after at most about that interval. The `25ms` in the file is the default, written out.